Does it matter who manages the service on Google Cloud if an application needs Claude to summarize conversations when asked? As far as the model list goes, it does not. One set of 17 models supports the on-demand compaction beta (Messages API, header `compact-2026-09-04`), and Microsoft Foundry (hosted on Anthropic) shares it. That set applies equally to Claude Models on Google Cloud (Google managed) and Claude Models on Google Cloud (Anthropic managed).